Structured outputs take over on Claude Sonnet 5.6 from any prefill that shaped the output format. Prefill, a caller-written last assistant turn, returns a 400 error on this model. Adopting structured outputs also means updating your schema keywords and your response handling. Classification has a second option, which is tools with enum fields. A prefill that existed to skip preambles needs neither feature: ask for a direct answer in the system prompt.